**An interface goes quiet, with no error, on Claude Opus 5.6**

An application can lose its between-tool-call narration or reasoning summaries after moving to Claude Opus 5.6 while every Messages API request still succeeds. What it displayed before depends on the old model. With Claude Sonnet 5 or Claude Opus 4.1, 4.5, 4.6, 4.7, 4.8 or 5, everything written between tool calls came as `text` blocks. With Claude Sonnet 5.5 and the `between_tools` thinking type, each progress update carried a summary. Claude Opus 5.6 leaves `thinking` blocks empty by default, and the `display` field of `thinking` requests summaries.